A metric's `label` keeps the metric panel understandable in the claude-api skill's full eval viewer. That panel appears above the Eval table and should read cleanly with no one explaining it, so any cryptic metric id needs a `label`. Display fixes of this kind are made in `_state.json` or in the eval runner's `grade` output, and the report is rebuilt afterwards.